# Skills and the Skills API

On the Claude Platform, a *skill* is a folder of instructions, scripts, and templates. Claude loads it only when a task calls for it. Skills are the way a developer gives an agent a team's expertise, such as a procedure to follow or a format to produce.

The *Skills API* handles a developer's own skills. With it, the developer uploads skills, versions them, and attaches them to any request. Skills run in Claude's code execution sandbox, which leaves the developer nothing to host. When the Skills API became generally available, Anthropic described the change as a simpler API for uploading and versioning skills.

## An application: Box Agent

A customer testimonial published by Anthropic describes the API in use: "The Skills API gave us a straightforward way to build specialized document creation into Box Agent."

The testimonial's example is a bank, and the work divides into three parts:

- **The skill** captures the firm's credit methodology and its approved memo format.
- **The inputs** are the financial statements and deal documents already in Box.
- **The output** is a source-grounded credit memo, which Box Agent produces by applying the skill to those documents. The memo is intended for analyst review.

The testimonial's conclusion about this arrangement was that "Banks get agents for complex workflows without building each one from scratch."